**Q: Road trip planner quickstart. Cookie holds a session ID that isn't the app's. What comes back?**

It depends on the route. The quickstart, found at `managed-agents/roadtrip-planner` in anthropics/claude-quickstarts, passes the ID through `ownedSession()` in `src/lib/client.ts`, which accepts only an ID that resolves, was created on the quickstart's planner agent, and is still live.

If the ID fails, the stream, chat and interrupt routes answer 403. `/api/session` handles it differently: it starts a new trip, so the caller never receives someone else's events.

For anyone extending the app, the README's advice is to keep `ownedSession()` in the path of anything that takes a Claude Managed Agents session ID from a client.